**`anthropic_beta_claude_tag_slack_channel`: look up the channel first**

`anthropic_beta_claude_tag_slack_channel` is the resource in Anthropic's Terraform provider that sets a Slack channel up in Claude Tag and manages its settings. Before you add one, look up the channel with the Claude Tag API (beta, Claude Enterprise organizations only). If the lookup doesn't return the channel, add the resource. If it does, the channel is already set up, so import it or write each setting that you want to keep.